**Which call in `anthropic-java` gives me an SSE feed for a Managed Agents session, and do I have to clean it up myself?**

Use `streamStreaming` on the session events service, which sits under `client.beta()`. It takes the session ID and delivers that session's events over SSE (server-sent events). Open it as the resource of a try-with-resources block, so that Java closes the stream when the block ends:

```java
import com.anthropic.client.okhttp.AnthropicOkHttpClient;

var client = AnthropicOkHttpClient.fromEnv();

try (var stream = client.beta().sessions().events().streamStreaming(session.id())) {
    // send your message and read events here
}
```

Here `session` is a Managed Agents session that you have already created. Sending the user message and reading events both belong inside the block, since the stream carries only events that occur after it opens.